**`promptSuggestions` and `sse` in the Browser SDK (Claude Agent SDK for TypeScript)**

`promptSuggestions` is an option of the Browser SDK's `query()` in the Claude Agent SDK for TypeScript. Version 0.3.193 added it to opt the remote CLI into emitting follow-up suggestions. `sse` is an earlier browser option: version 0.3.169 added it to `BrowserQueryOptions`, with the type `SSEOptions`, as an alternative to `websocket` for consumers who prefer Server-Sent Events.